**Is a bare `create_task` enough?**

*Terse one: webhook wakes my self-hosted Managed Agents worker, I fire `asyncio.create_task(drain())` and return. Anything missing? We may port this to other SDKs later.*

`asyncio.create_task` is the right way to launch the background drain of the work queue in Python. One caution applies: if your web framework may garbage-collect the task, hold a reference to it.

```python
tasks = set()  # module level

# inside the webhook handler
task = asyncio.create_task(drain())
tasks.add(task)
task.add_done_callback(tasks.discard)
```

For the ports, TypeScript starts the drain as a detached promise, and Go starts it in a goroutine off `context.Background()`. In all three languages the Claude Managed Agents webhook handler acknowledges the delivery without waiting, since a session run outlasts the delivery timeout, and the process has to stay up until the drain ends.